**Q: How many tools does the xTiles plugin for Claude have, and what areas do they touch?**

The Claude marketplace listing for xTiles names 24 tools, and every one of them begins with the prefix `xtiles_`. Their names cover nine kinds of object, shown here with one example each:

- Projects: `xtiles_list_projects`
- Views: `xtiles_get_view_content`
- Tiles: `xtiles_create_tiles_from_markdown_in_view`
- Planners: `xtiles_get_planner_content`
- Tasks: `xtiles_update_task`
- Workflows: `xtiles_get_workflow`
- Collections: `xtiles_get_collection_content`
- Page layouts: `xtiles_get_page_layout`
- Users: `xtiles_search_users`

After the prefix, each name starts with one of six verbs: create, delete, get, list, search or update.